MCP tunnels, which connect Claude to Model Context Protocol (MCP) servers inside a private network, work with two products: Claude Platform, where they are in research preview, and Claude Enterprise. Pick the product in which you want to use the private server. Claude Platform covers apps and agents that you build, and Claude Enterprise covers organization members who work in claude.ai.